**Two ways a history with async results gets rejected**

Running or late tool results anywhere in `messages` place lasting demands on a Claude Messages API request. Leaving the wait tool out of `tools` yields a 400 reading `a request with a running or late result needs an entry for the wait tool`. Listing it but losing it through a mid-conversation tool change yields `must leave the wait tool available after its last message`. Completed work gives no exemption from the second rule, because it depends on which results `messages` contain and not on whether a call is still active.